**Q: Can I tweak `input.target` directly inside my click handler, then deep-merge `input` into my backend's options object?**

Both need care in a driver for the Anthropic TypeScript SDK's beta browser toolset (`browser_toolset_20260801`). Nested values like `input.target` are shared with the message history, so never edit them in place. When you need a different value, replace it with a new one.

The recursive merge is possible, with one guard. The keys `__proto__`, `constructor` and `prototype` arrive at your member just as the model sent them, so a deep merge of `input` into another object has to skip those three keys.